A web developer helping a machine shop wants to know how to box up content on a report page so it matches the rest of the Claude for Manufacturing plugin. She also has a twelve-column parts table that pushes the whole page sideways.

The plugin's shared style guide, `shared/artifact-style.md` in the `anthropics/claude-plugins-official` repository, answers both with its panel pattern. Content in an HTML artifact (a page a skill produces) sits in bordered panels: the card color `--paper-raised` on the page background `--paper`.

```css
.panel {
  background: var(--paper-raised);
  border: 1px solid var(--line);
  border-radius: 4px;
  padding: 1.5rem;
}
```

Panels stack with `gap`, not margin. For the parts table, the guide gives wide tables their own `overflow-x: auto` wrapper, so that the page itself never scrolls sideways.